A graduate student installed the Baton plugin on her lab laptop last week to keep her analysis tasks organised across Claude Code sessions. She is unsure whether anything is actually happening behind the scenes, and the plugin showing as installed does not settle the question.

Baton's `baton-doctor` skill exists for this doubt. It checks that Baton's hooks, the local triggers that keep each task's logbook in order, actually run on this particular machine. That is a stronger test than confirming the installation, which tells her nothing about whether the hooks fire. The skill also shows when each hook last ran, so she can see direct evidence of activity. One of the cases it is meant for is exactly hers: the user asking whether Baton is working.